A new contributor to an open-source project is hand-editing a plan and has four pieces for one point: a sentence, a mockup, a question for the maintainer and two sub-points. He is unsure what order they go in.

In the html-plan plugin, each point is a `doc-claim`, and its contents follow a fixed order. First comes a `<p>` holding the claim, in which `<code>` and `<b>` are allowed. Next comes one exhibit, such as his mockup. Then, if needed, a `doc-ask` or a `doc-note`. Child claims come last.

The maintainer who reads the page gets numbered claims, and a tap on a claim opens it and every claim under it. Every closed parent shows a count of decisions, parents stay pinned while scrolling, and every claim has a comment button.